# Building an MCP App UI with no bundler

Build tooling is optional for an MCP App, the interactive UI that an MCP server shows in a Claude conversation. The HTML can pull a prebuilt file, `app-with-deps.js`, from a CDN inside a `<script type="module">`. Whenever the installed `ext-apps` package changes version, update the number in the URL too. The resource's `resourceDomains` CSP setting has to allow `https://unpkg.com`; for production, serve the script from your own origin or bundle it into the HTML. The JavaScript class that the file exports is `App`, constructed with a name and a version.

```js
import { App } from "https://unpkg.com/@modelcontextprotocol/ext-apps@1.7.5/dist/src/app-with-deps.js";
const app = new App({ name: "Dice View", version: "1.0.0" });
```